A 409 status from an attempt to delete a Claude project through Anthropic's Compliance API is what comes back when chats are still attached to that project. Attached chats block the deletion, because a project has to be free of them before it can be removed. This rule belongs to the Delete project operation, which is called with `DELETE /v1/compliance/apps/projects/{project_id}`.